Check for room to run one more tunnel client before you switch a Docker Compose host of an MCP tunnel in Claude Enterprise to a new connect token. The switch starts an extra client for a short time, next to the one already running. Plan to carry out every step in a single shell as well. The cap that the tunnel has to be under is its tunnel client limit.